**Q: I administer Jira for my team. My understanding is that Claude's Atlassian plugin works with the permissions each person already has in Atlassian. Correct?**

Yes, that is correct. The Atlassian plugin in the Claude Marketplace works with the user's existing Atlassian permissions. Using those permissions, it searches, reads and updates Jira, Confluence, Bitbucket, Loom and other Atlassian apps, so it can make changes as well as look things up. Plugins in the Claude Marketplace connect a team's apps, data and tools to Claude, and Atlassian is on the marketplace's "Most popular" list of plugins that teams reach for first.